After moving his Model Context Protocol (MCP) client to protocol version `2026-07-28`, Emeka sees that some servers no longer ask which folders the user has open. His client announces folder support on its first request only.

The folder list is MCP Roots, the directories and files a client exposes to servers. In version `2026-07-28`, a client that supports it MUST declare the `roots` capability on each request, under `_meta.io.modelcontextprotocol/clientCapabilities`:

```json
{
  "_meta": {
    "io.modelcontextprotocol/clientCapabilities": {
      "roots": {}
    }
  }
}
```

Servers SHOULD check for this capability before using roots, so Emeka needs to attach the block to every request, not just the first. Roots is deprecated as of this same version, and an existing client like his SHOULD migrate to tool parameters, resource URIs, or server configuration.